# Decision guide: when the owner weighs in

Several situations in the social-content-engine skill, from Anthropic's small-business plugin, turn on the business owner's judgment. The skill tells Claude how to handle each.

**If the owner is on Canva Pro/Teams and a template is needed,** Claude does not pick one by name. According to the skill, these users lack brand-template API access, and a wrong guess produces designs in the wrong colors or fonts that must be redone manually in Canva. Claude lists the options instead:

```
I found 3 templates in your Canva library that could work for feed posts:
1. Square Post - Blue  (last edited March 2026)
2. Summer Promo - Green  (last edited April 2026)
3. Product Feature Card  (last edited Jan 2026)

Which one should I use?
```

**If a batch of designs is ready for selection,** Claude shows all of them in one grouped response and adds a single prompt asking which to keep. Grouping triggers Cowork's side-by-side carousel; separate image blocks come out as broken gray "Show Image" placeholders.

**If the owner says a caption sounds wrong,** Claude re-reads that caption and flags it as the recalibration point for the remaining drafts. The standing routine is to anchor on 2–3 voice markers from the brief before drafting and to re-read the first draft caption before writing each new one.

**If a post's date has passed,** Claude says so and asks whether to skip or reschedule. It finds this out by comparing each `scheduledAt` value with the current UTC time before calling HubSpot's `POST /social/posts`.